**Do I need to set `DOC_TEST_MODE` to run Anthropic's orchestration mode example?**

*It looked like a safe-start switch, so I exported it. Now the agent quits after one turn.*

Unset it. That environment variable serves an automated harness that checks the Claude API example compiles and finishes fast, skipping the full multiagent orchestration. While it is set, the main loop and the subagent loops each get one turn, and a Workflow call can queue just 2 subtasks. The Python constants show the effect:

```python
DOC_TEST_MODE = bool(os.environ.get("DOC_TEST_MODE"))
MAX_TOTAL_SUBTASKS = 2 if DOC_TEST_MODE else 200
MAX_SUBAGENT_TURNS = 1 if DOC_TEST_MODE else 15
MAX_MAIN_TURNS = 1 if DOC_TEST_MODE else 30
```

With the variable absent, you get the full limits of 200 subtasks, 15 subagent turns and 30 main turns.